**An expense dashboard without upgrading**

Dele, a nursing student on Claude's Free plan, tracks spending in a notebook. He would like something interactive that adds up categories, but he assumes that building it needs a subscription.

It doesn't. On every Claude plan, including Free, Claude can build dashboards, trackers, flowcharts, interactive pages and working code as artifacts right in the conversation. An artifact is an output that appears in its own window beside the chat, ready to use and refine. None of these need Claude Design, Claude Slides or Claude Docs, the paid-plan experiences for designs, decks and living documents.

Dele types, "Build an interactive dashboard that lets me input monthly expenses and see a breakdown." On Free, the dashboard stays with the conversation that created it, so he returns to that chat to use it.